One team may build both a feature that sends Messages requests and an agent that works inside a sandboxed session, with uploaded files needed in each. On the Claude API, neither half is blocked and neither restricts the choice of model: the Messages API and Managed Agents are both marked Available, each for all models. What the two products draw on is the Files API, the Claude Platform feature that stores a file and returns its `file_id`.